`actor_ids[]` and `status[]` are two optional filters on List Connector Request Requesters, the Claude API endpoint listing members who asked for a directory connector. `actor_ids[]` takes at most 100 user IDs prefixed `user_` and keeps only those members' requests. `status[]` keeps only requests whose status is among the values given: `approved`, `denied` or `pending`. When `status[]` is omitted, requests of every status are returned. The endpoint is part of the beta Connectors API, available only to Claude Enterprise organizations without HIPAA readiness enabled.